`claude-haiku-5-5` is the Anthropic model ID for Haiku 5.5. In Claude Code v2.1.293 or later, passing it to the `--model` flag selects Haiku 5.5 on the Amazon Bedrock Invoke API:

```bash
claude --model claude-haiku-5-5
```

The value is the Anthropic model ID itself, with no inference profile prefix such as `us.` in front of it.